**The channel object from my Claude Tag update call lacks the instructions we set on the workspace. Is my diff broken?**

No. In the Claude Tag API (beta, Claude Enterprise organizations only), the update response shows the settings that the Slack channel stores, not those it inherits. Stored values are also what a version-control sync compares with your configuration.

When a stored setting isn't declared in your configuration, clear it by sending `null`, which is `None` in the Python SDK:

```python
client = anthropic.Anthropic()

channel = client.beta.organization.claude_tag.slack_channels.update(
    "slch_011CZkZmRt4vNq8sHbYw2KdX",
    settings={"instructions": None},
)
```

Look at the old value first. Clearing a stored `false` can turn Claude on, and clearing a `restrict` guest policy can let Claude answer while a Slack guest is present. A stored reply mode or restricted runner pool environment can't be cleared.